**Q: If we set up Claude Tag to turn Slack requests into code, I assume it merges the small fixes itself. Is that right?**

Not under the "Thread to PR" starter instruction in the Claude Tag guide for startups (November 13, 2026). It says: "Never merge; a person reviews and approves."

That instruction has Claude work on each bug or small feature in its own Slack thread, checking for an existing ticket and reading the related code first. When details are missing, Claude is told to ask for them, or for a real example, instead of guessing. A draft pull request is opened if the change is small and contained, with a short summary of what changed and how it was tested. For anything too big or risky, Claude is to say why and suggest a ticket.